**Compiler settings for a TypeScript MCP server on SDK v2**

To compile an MCP server's TypeScript from `./src` (`rootDir`) into `./dist` (`outDir`), picking up files through `"include": ["src/**/*"]`, set `target` to `ES2022`, `lib` to `["ES2022"]`, and both `module` and `moduleResolution` to `Node16`. Turn on `strict`, `esModuleInterop`, `skipLibCheck`, `forceConsistentCasingInFileNames`, `declaration` and `sourceMap` as well. These are the `tsconfig.json` values recommended by the Node/TypeScript MCP server guide for SDK v2, the file `skills/mcp-builder/reference/node_mcp_server_v2.md` of the mcp-builder skill in Anthropic's anthropics/skills repository.

```json
"target": "ES2022",
"module": "Node16",
"moduleResolution": "Node16",
"outDir": "./dist",
"rootDir": "./src"
```